**Smart Reports delegated admin** is a permission in Claude Enterprise that appears under **Product controls** in **Organization settings > Roles**. An organization can add it to its own roles instead of relying on the **Smart Reports delegates** role, which smart reports creates automatically. Adding the permission to a role isn't enough on its own: each person still needs a scope, meaning the groups, departments, or cost centers they can report on.